**Rolling back or falling back from Claude Sonnet 5.6**

A rollback to Claude Sonnet 5.5 leaves the older model without the reasoning that Claude Sonnet 5.6 produced earlier in the conversation. The loss isn't permanent: with the whole history still being sent to the Messages API, a later return to Claude Sonnet 5.6 makes its thinking blocks (its stored reasoning) readable to it once more. For a switch away that preserves the reasoning, the only target is Claude Opus 5.6.